`requires_action` is a stop reason on the session idle event in Claude Managed Agents. It says that the session is waiting on the client, so the stream loop must continue. Each paused tool call is answered at its own event, not at the idle event. In the Anthropic Java SDK, `isRequiresAction()` tests for this reason, and the loop breaks only when an idle event has some other one:

```java
if (event.isSessionStatusIdle()
        && !event.asSessionStatusIdle().stopReason().isRequiresAction()) break;
```

Here `event` comes from the stream opened by `client.beta().sessions().events().streamStreaming(session.id())`.